**Reading a `bundle_plugins` response, field by field (Python SDK)**

Both reading and updating the plugins of a Claude Tag Bundle return an object of the same shape. A Bundle gives Claude tools in the Slack channels and workspaces it's attached to, and the Claude Tag API that manages it is a beta for Claude Enterprise organizations only.

```json
{
  "type": "bundle_plugins",
  "bundle_id": "capp_011CZkZjLP1cWxj5EtMmdgbq",
  "plugin_ids": ["plugin_01Hq3vX8kZcN2mB7pR4tY9wL"]
}
```

The `type` field is `bundle_plugins`. The `bundle_id` field names the Bundle, and its value starts with `capp_`. The `plugin_ids` array holds one ID per plugin, each starting with `plugin_`.

Treat `plugin_ids` as a record of entries rather than proof of what Claude loads. It can contain plugins that don't load, such as deleted ones. There's no need to filter those out before writing, because an update accepts them back.

The array is also the input to the next update. In Python, retrieve it, edit it, and send all of it:

```python
import anthropic

client = anthropic.Anthropic()
bundle_id = "capp_011CZkZjLP1cWxj5EtMmdgbq"

before = client.beta.organization.claude_tag.bundles.plugins.retrieve(bundle_id)
wanted = list(before.plugin_ids) + ["plugin_01Mr2wP7sU3aJ8vX5cY6nS9t"]

after = client.beta.organization.claude_tag.bundles.plugins.update(
    bundle_id,
    plugin_ids=wanted,
)
for plugin_id in after.plugin_ids:
    print(plugin_id)
```

After the update, the response's `plugin_ids` is the Bundle's new list, here with two entries.

What the array omits matters as much as what it holds. Each plugin left out of `plugin_ids` is removed from the Bundle, including one that somebody attached in claude.ai between the `retrieve` call and the `update` call. An old copy of the array is therefore unsafe input, and an empty one removes every plugin.